**I opened a chat with Anthropic support about a Claude problem, and I want our IT admin to see it too. How do I add her?**

Use email for that. When you start a conversation in Anthropic's support messenger, you are the only participant. Support replies are also emailed to the address on your Claude account, and that email thread belongs to the same conversation.

Reply to the conversation from that email thread and put your IT admin in cc. From then on, anything she sends in reply becomes part of the same support conversation. The same method works for any colleague you want involved, for example the user who is actually affected by the issue.